A cloud administrator runs her own server that hands out Claude Desktop settings. Staff reach Vertex AI by signing in with Google, and she is unsure when to switch to the new spelling for that method.

Claude Desktop v1.40609.0 (2026-08-27) changed the Vertex AI credential kind for Google sign-in to `inferenceCredentialKind: "interactive"`, matching other providers. The older value `oauth` was kept working until October 7, 2026 (12:00 PM Pacific Time).

Delivery format decides the timing. Her self-hosted bootstrap server delivers nested JSON, as does a Setup JSON export. With nested JSON, `oauth` should stay until the whole fleet is on v1.40609.0 or later, because an older desktop drops the Google client ID from a nested `interactive` credential and Vertex sign-in stops working. Flat MDM keys, .mobileconfig files and .reg files are unaffected.